**Design note: an alert on changes to how workspace data is handled**

This note proposes an internal alert built on the Claude Compliance API's activity feed (`GET /v1/compliance/activities`). It fires when a setting changes where a Claude Platform workspace's data goes or how it is treated.

*External Storage.* We watch `platform_workspace_external_storage_attached`. After the attach takes effect, the prompts and completions that Anthropic retains from the workspace go to the storage's bucket. We also watch `platform_workspace_external_storage_detached`, which has three possible causes: an update cleared the storage, an update changed it, or the workspace was archived. To tell the last cause apart, the alert also reads `platform_workspace_archived`. It reads `platform_workspace_created` to learn of new workspaces.

*Workspace settings.* `platform_workspace_anthropic_human_review_updated` is used for both enabling and disabling the Anthropic human review setting, so the type name alone does not give the direction. `platform_workspace_inference_data_retention_disabled` needs careful labeling in the alert text, because the thing disabled is the workspace's zero data retention override.

*Telemetry scope.* A telemetry destination keeps a workspace list whose type is "include" or "exclude". The alert translates events as follows:

| Activity | "include" list | "exclude" list |
|---|---|---|
| `platform_telemetry_destination_workspace_added` | Spans start arriving | Spans stop arriving |
| `platform_telemetry_destination_workspace_removed` | Spans stop arriving | Spans resume, unless the destination was deleted |

Removal events come from edits to the list and also from deletion of the destination.

*User profiles.* Two types are included: `platform_user_profile_google_managed_data_controls_updated`, for updates to a profile's Google-managed data controls, and `platform_user_profile_deleted`.